The `with_middleware()` method of the Anthropic Python SDK yields a client copy that carries extra middleware (request-intercepting functions). A request made through the copy runs the client's own middleware plus the added one, and the original client stays as it was. The copy shares the original's HTTP client, so it must not be closed.

```python
import time


def timing_middleware(request, call_next):
    start = time.perf_counter()
    response = call_next(request)
    print(time.perf_counter() - start)
    return response


message = client.with_middleware(timing_middleware).messages.create(
    model="claude-opus-5-6",
    max_tokens=1024,
    messages=[{"role": "user", "content": "Hello, Claude"}],
)
```